**Q: I switched my project over to a WSL session in Claude Code Desktop and can't get at my plugins. I figured everything in Desktop carried over to WSL. What did I misconfigure?**

You didn't misconfigure anything. Plugins are not available in WSL sessions, which are the Code tab sessions that Claude Code Desktop on Windows runs inside a WSL 2 distribution. Much of Desktop does carry over: parallel sessions, side chats, visual diff review, branch and pull request status, and worktrees all work there. Plugins are one of the exceptions. If your workflow depends on them, weigh that against the reason for using WSL, which is avoiding slow file access and broken file watching when the repository lives in the distribution's filesystem.